Finance domain knowledge, task completeness and accuracy, and presentation quality are what Anthropic gauges, using a mix of rubrics and preferences, when it measures Claude on analyst work. The test set holds roughly 50 investment and financial analysis use cases drawn from tasks common in investment banking, private equity, public investing, and corporate finance. Claude generates and reviews spreadsheets, slide decks, and word documents in a combination of code execution and tool use agentic harnesses. This internal Anthropic evaluation is called Real-World Finance.